**Which events show spend limit changes in the Claude Compliance API activity feed?**

*Q: Is there an audit event for when someone adds, edits or removes a usage credit spend limit? What do I filter on?*

The Claude Compliance API's activity feed, `GET /v1/compliance/activities`, has three activity types for this. `extra_usage_spend_limit_created` is recorded when a usage credit spend limit is created, `extra_usage_spend_limit_updated` when one is updated, and `extra_usage_spend_limit_deleted` when one is deleted. Pass those names in the `activity_types[]` query parameter to see only these events.

All three carry `spend_limit_id`, the tagged ID of the spend limit, so you can follow one limit across its events. That field is optional and nullable, so your parser should accept records where it is missing or null.